Create with Claude, the flow for building a Claude plugin from scratch, can begin from a single sentence describing the plugin. This prompt is enough to start:

```
I need a plugin for our customer success team
```

Claude follows up with questions about the workflow, the tools involved, the team's standards and how edge cases are handled.